**Design note: recording fallback credit in a cost ledger**

Our service retries refused Claude requests on a fallback model and uses fallback credit, a beta feature, to redeem the credit token that comes with a refusal. This note records how the ledger treats those retries.

*No separate line for the credit.* The credit appears as a shift of tokens within the retry's `usage`: out of `cache_creation_input_tokens` and into `cache_read_input_tokens`, one for one. The ledger prices each field at the fallback model's own rates, since cache read prices differ between models.

*Bounds on the amount.* The ledger doesn't copy the refused request's cache read count as the credit. The platform measures the amount using the fallback model's count of the prompt, and the refused request's cache reads serve only as a ceiling. For valuation, the credit uses the 5-minute write price.

*Zero is valid.* A token can be redeemed and still move no tokens, for instance when the prompt is already in the fallback model's cache. Alerts should not treat that as an error.

*Cache state.* A credited retry still populates the fallback model's cache. Forecasts may assume that the next turn on that model is able to read it.

*Final outcomes.* Retries that the API rejects are entered at no cost. Retries served at the normal price are closed as they stand, with no pending adjustment, because credit never arrives retroactively. For best-effort retries, which complete at the normal price if the token fails, we store `usage.fallback_credit.status.reason` beside the entry so the cause can be traced.